**Key options for `mcp-publisher login dns` and `login http`**

`mcp-publisher login dns` and `mcp-publisher login http`, the domain-based logins for the official MCP Registry (in preview), support the same four kinds of key:

- a local Ed25519 key, passed with `--private-key` (needs OpenSSL 3.0 or later)
- a local ECDSA P-384 key, passed with `--private-key` plus `--algorithm ecdsap384`
- a Google KMS key, through the `google-kms` subcommand, set up as Ed25519
- an Azure Key Vault key, through the `azure-key-vault` subcommand, set up as ECDSA P-384